Six nested loops, one per speed idea, make up the test script for a sailing-weather briefing app on the Claude API. Its developer wants every idea tried with every other against the app's eval, the set of tasks used to score quality. A full cross of every latency lever (a change that might shorten the wait) with every other is unaffordable on any real eval.

A measured search in stages replaces the loops. After agreeing a plan and running the current setup as a baseline, the developer measures caching, sweeps model x effort x thinking together, measures each remaining change once, and tries sets of those changes only on the best setups. The app's harbor-notice summarizer is a second workload, so it gets its own run through the stages. The search assumes an eval covering the workload, many changes to weigh, and a budget approved or about to be.